**Does an async summary come back in a different format?**

*I assumed background compaction on the Claude API has its own response shape, so I budgeted time for a second parser and new error handling.*

You need neither. The compaction request and the compaction block it returns (the summary that stands in for earlier messages) are identical to those in the regular compaction loop. Continuing from the summary works the same way, and so does handling a missing summary or an error. Background compaction, in beta under the `compact-2026-09-04` header on select models, differs in two respects only. First, the request runs while the conversation continues on its full history. Second, the swap waits until the block arrives. Spend the time on the swap logic, which must keep any turns added while the request ran.